**A rebuild that fails because of one stray `null`**

Picture verifier code that fills every missing key with `null`. For an Access Transparency event with no `workspace_id`, that is correct: the leaf (the event's entry in the beta transparency log of the Claude Compliance API) contains `"workspace_id":null`. For an event with no `user_profile_id`, it is wrong, since the leaf has no such key, and the same holds when the feed serves `null` for it. Code that turns `""` into `null` is also wrong, as the two are distinct. The difference comes from field class: `workspace_id` is a required field and `user_profile_id` is an optional field.